# Two hosts, two recoveries: planning for lost `data/` per host

A team runs one Claude Enterprise MCP tunnel on Docker Compose across a first host and an added host. The setup component created the certificate authority (CA). Only the first host's `data/` has a current backup. The plan below covers total loss of `data/` on either machine (release 3.0.0 or later for a research preview tunnel).

## First host, backup available

Restore `data/` with the same owner and mode. Treat the restored server certificate as possibly expired and update it before creating both containers again. The cases are checked in order: your own server certificate, then added host, then first host. The first two don't match here, so renew from the deployment directory:

```bash
docker compose run --rm -T setup renew-cert --output=dir:/data --renew-before=720h
```

## Added host, no backup

1. Run `sudo install -d -m 0700 -o 65532 -g 65532 data`.
2. Store the connect token again without starting the stack.
3. Copy the certificate from the first host.
4. Create both containers again, unless switching to a CA that setup added has done it.
5. Ask an Owner to revoke the old connect token if the stored one is new.

Setup has no place in step 3. On an added host it can give the tunnel a second CA and replace that host's certificate.

## If the assumptions change

- **The first host's backup isn't current:** use the five-step rebuild, with step 3 becoming a setup run with a new token.
- **The team brings its own CA:** in a rebuild of the first host, step 3 copies that CA in.
- **The team brings its own server certificate:** copy it in on either host, whether restoring or rebuilding.